**A tab-by-tab walkthrough of the full claude-api eval viewer**

This walkthrough inspects a `report.html` built by `build-report.mjs`, the full eval viewer of the claude-api skill. The example flow has a baseline and two further variants (changed versions of the app), `v1` and `v2`. The goal is to find render bugs by opening the file and clicking into samples before anyone else reads it.

**Stop 1: the Summary chart.** Read the y-axis. Ticks should be short numbers, and a long one such as `6.838607594936709` reveals a missing formatter. Next, find any metric where lower is better, for instance cost, latency or error rate. Neither the chart nor its colour scale should suggest that a higher value wins, since that inverts a reader's first impression.

**Stop 2: the Summary table.** With more than one variant, every non-baseline row gets clicked, so here both `v1` and `v2`. Each click opens a drawer that should contain a diff and a rationale. That content is drawn from the variant's `change.md` / `change.patch`; an empty drawer for `v2` would mean `v2` lacks those files.

**Stop 3: the Transcripts tab.** Open two examples at minimum. In each, look for three things:

1. the system prompt inside a collapsible card,
2. distinct bubbles for user turns and for assistant turns,
3. a dedicated card for any tool call and for any tool result.

**Stop 4: the Eval table.** Choose one case that passed and one that failed, and click into both.

The sample sizes differ by stop. Transcripts need at least two examples and the Eval table needs a pass and a fail, while the Summary table is checked for all non-baseline rows.